**`tunnel_domain` and suffix stripping**

`tunnel_domain` holds the base domain assigned to an MCP tunnel (Claude Platform, research preview). The proxy first looks for a `routes` key that equals the incoming hostname exactly. Failing that, it strips the `tunnel_domain` suffix and matches the subdomain that remains, which is what makes a bare key usable:

```yaml
tunnel_domain: <tunnel-domain>
routes:
  wiki: http://10.0.0.5:8080
```

A request for `wiki.<tunnel-domain>` matches the key `wiki`. When `tunnel_domain` is empty, keys must be exact full hostnames.